A developer who wants Claude to choose its own reasoning depth on each request can pick from 18 models on Claude Platform. The 4.x choices are `claude-opus-4-8`, `claude-opus-4-7`, `claude-opus-4-6` and `claude-sonnet-4-6`. The others are `claude-fable-5-2`, `claude-mythos-5-2`, `claude-fable-5-1`, `claude-mythos-5-1`, `claude-fable-5`, `claude-mythos-5`, `claude-mythos-preview`, `claude-opus-5-6`, `claude-opus-5-5`, `claude-opus-5`, `claude-sonnet-5-6`, `claude-sonnet-5-5`, `claude-sonnet-5` and `claude-haiku-5-5`. The feature that all of them support is adaptive thinking, and its status is stable.